Nadia's platform team already operates its own machines with custom build tools installed, and it wants its agent's work to run there. The agent uses Claude Managed Agents (CMA), and the team writes its glue code in TypeScript.

Self-hosted sandboxes fit this setup. The client of the Anthropic TypeScript SDK added support for self-hosted sandboxes in CMA in version 0.97.0, released on 2026-05-19, and the same release included sandbox helpers.

The team also wants memory in that environment and control over the agent's web search settings. Those came three months later: version 0.120.0, released on 2026-08-19, added self-hosted sandbox memory and Managed Agents web search config. Version 0.97.0 is enough for the sandbox and its helpers, but Nadia's full list calls for 0.120.0 or later.